Sending `null` to clear a value in `external_user_details` on a Claude Platform user profile fails with a `400`; those values can be replaced, field by field, but never cleared. A new `name` or `access_type` also replaces the stored one, and anything left out of the request stays untouched. These rules apply when you record changed details or account status for an end customer (a company rebrands, you suspend an account), which you do with `POST /v1/user_profiles/{id}`.